Where do the stored copies of a conversation end up? A developer at a recipe-planning app, which calls Claude through Google Cloud's Agent Platform, is drawing an architecture diagram and wants those copies to sit in storage inside the company's own Google Cloud project.

Enterprise Frontier Safeguards (EFS) works that way on Agent Platform. Cloud Storage buckets in the customer's Google Cloud project hold encrypted copies of the prompts and responses that EFS covers, so the diagram can show those buckets inside the company's project. EFS is in beta, and it covers only the endpoints and models listed in the setup guide from the Anthropic account team. Batch prediction is outside its coverage. EFS must not be used for traffic that includes protected health information (PHI). To begin, the developer asks the Anthropic account team for access and the setup guide.